A business reporter is writing about how AI companies spend money on training engineers at other firms. He needs Anthropic's figures: how much it is committing, how many people it wants to train, and by when.

Anthropic gives three numbers for Claude Frontier Academy, its nomination-only program for building hands-on skills with Claude. The initial investment is $100M, and it starts with the Frontier Deployed Engineer (FDE) Residency, a program for hands-on software engineers. Anthropic's stated target is 10,000 Frontier Deployed Engineers by the end of 2027. Additional programs are to be announced in 2027. For accuracy, the reporter should call the $100M an initial investment, present the 10,000 as a goal with a deadline, and describe the further programs as not yet announced.